The Messages API is one of the building blocks on Anthropic's Claude Platform for integrating Claude into products. It has a HIPAA-ready feature set that includes prompt caching, web search, and structured outputs. Anthropic says that coverage is expanding over time. Healthcare customers on the Claude Platform can sign a BAA (business associate agreement) with no Zero Data Retention requirement.